**Arguments and outputs for the Claude Tag Slack workspace data source in Anthropic's Terraform provider?**

The `anthropic_beta_claude_tag_slack_workspace` data source has four optional arguments and five read-only attributes.

The optional arguments are `betas` (extra `anthropic-beta` header values), `find_one_by` (a lookup by Slack's own workspace identifier), `id` (the workspace's identifier, starting with `slws_`) and `include_inherited` (a Boolean that switches `settings` from stored values to the values that apply).

The read-only attributes are `created_at` (when the workspace was set up), `settings` (the stored or applied settings), `slack` (Slack's own identifier for the workspace), `sources` (the settings level each value comes from) and `updated_at` (when Claude Tag's record of the workspace last changed).